**Q: Writing smoke tests for a Notion MCP integration on `claude-opus-5-6`. What kind of prompt should I expect to produce a tool call?**

Pick a prompt that asks for something the tool is described as doing. With a server attached through the MCP connector (beta, Messages API), supported models such as `claude-opus-5-6` call a Model Context Protocol tool when the user's request maps to that tool's described capability.

"What's in my Projects database?" makes a good positive test, since it triggers the Notion tool. "How do Notion databases work?" makes a good negative test. It is a general knowledge question about the service, and Claude answers those directly without calling the tool.